A running result, which is a `tool_result` block with `status: "running"` on the Claude Messages API, doesn't always lead Claude to call the `wait` tool. If Claude has other work, it calls other tools instead, and the application answers those calls in the usual way. When the slow async tool does finish, the application includes its result in the next message that it sends.